**Q: What are the folders like `skills/general/` and `skills/oauth/` in the Zoom plugin? Should I start there?**

Those folders belong to the original Zoom product-specific reference library, which the Zoom plugin for Claude (in `anthropics/knowledge-work-plugins`) keeps under `skills/`. The README lists eight of them under the heading "Deep References": `general`, `rest-api`, `meeting-sdk`, `video-sdk`, `webhooks`, `websockets`, `oauth` and `zoom-mcp`.

They are not the intended starting point. The README calls them "supporting references, not the primary entry surface." The plugin is meant to route you into the right Zoom references without making you read the whole doc tree first, and a slash workflow such as `/start` takes an app idea and sends you to the right product and build path.